**Escape and `/rewind` in Claude Code**

The Escape key stops Claude immediately in Claude Code, which is useful as soon as you notice it heading in the wrong direction. The `/rewind` command goes further by restoring both the conversation and the code to a previous checkpoint. Double-tapping Escape is another way to perform that restore. Correcting course early with these controls avoids spending tokens on a wrong path.

```text
/rewind
```